A program lead at a city agency had approval to bring Claude into her department's work at the end of October 2026, but her team had never rolled out an AI tool. She wondered whether Anthropic offered government customers any help with putting it in place, beyond a lower price.

Anthropic's October 27, 2026 announcement said such help was planned. Alongside a new agreement with the General Services Administration (GSA), which gave government agencies, including local governments, 40% off Claude Enterprise, Claude for Government, and the Claude API, Anthropic said a program to help agencies implement Claude would follow "in the coming weeks." On the announcement date the program was still ahead, while the discount already applied to direct purchases from Anthropic. She could list the implementation program in her plan as expected support.